**Q: Which ip-legal setting matters most? I assumed it was the jurisdiction list.**

The plugin's cold-start-interview skill gives that title to something else. In the claude-for-legal ip-legal plugin, the approval setting for letters is called "the single most important setting in this plugin," because "sending a C&D starts a fight." A C&D is a cease-and-desist letter. The interview has you confirm the approver for each letter type. It also says that when you tell the cease-and-desist skill to draft a letter, the draft is run through the approver you named and waits for sign-off before it goes anywhere.